A garden centre runs a question box on its website, where an LLM answers from the shop's plant-care leaflets. A customer writes to the owner, Hélène: "It told me to prune in autumn. Which leaflet says that? I want to check before I cut." Hélène has no way to tell her.

The citations feature of the Claude API addresses this gap. When Claude answers a question about documents supplied in the request, it can return detailed citations that point to the passages behind its answer. The people using the application can then track where a piece of information came from and verify it themselves.

Hélène's developer sends each leaflet as a `document` content block with `"citations": {"enabled": True}`, as written in Python. The API response then carries structured citation data next to the answer text, which the site can display under each reply. The feature is supported on all current Claude models.